# Decision guide: which test does a control need?

Testers doing SOX 404 work can use the audit-support skill in Anthropic's finance plugin to choose a testing approach. The skill offers no audit or legal advice, and qualified financial professionals should review the resulting workpapers.

**If a person performs the control using judgment,** it is a manual control, and five attributes are tested. Check that the performer was the right person and held proper authority. Check that the work was done within the required timeframe. Look for evidence of the review in a signature, initials, an email or a system log. Establish whether the reviewer had sufficient information to review effectively. Confirm that exceptions were identified and appropriately addressed.

**If that person relies on system-generated information,** it is an IT-dependent manual control and needs two tests. One covers the review, approval and follow-up on exceptions. The other covers the completeness and accuracy of the underlying report or data, known as Information Produced by the Entity (IPE), and confirms that the reviewer worked from complete and accurate data.

**If an IT system enforces the control with no human intervention,** it is an automated control. Test the design by confirming that the configuration enforces the control as intended. Operating effectiveness then depends on whether anything changed:
- With an unchanged configuration, a single test is typically sufficient for the period, supplemented by testing the IT general controls (ITGCs) over change management.
- After a system change, the control is tested again.

For automated controls, the skill also calls for verifying that the change management ITGCs are themselves effective.